An operations director runs two factories whose machines and shop-floor terms differ. He worries that a setup interview will record one factory's answers and treat them as true for both.

The onboarding interview of the Claude for Manufacturing plugin accounts for this in its order. Of its ten groups, Sites is group 6 rather than last, and the reason given is that three groups are site-scoped, meaning their answers can vary by plant: group 4 (Time configuration), group 5 (Vocabulary and report depth) and group 7 (Capability profile and machining data). The `onboarding` skill also tells Claude to ask whether there is more than one plant before capturing anything that varies by plant. The director should therefore be asked how many plants he has before any plant-specific values are recorded. The Sites group itself is asked and short.